# Worked Example: A Thin Search on a Habitability Rule

Consider an eviction case involving a broken heater. A student at a law school clinic runs `/legal-clinic:memo`, the memo skill of the legal-clinic plugin in Anthropic's claude-for-legal repository. The memo needs the state's rule on the warranty of habitability, and a query to the clinic's configured research tool brings back few results.

The skill's "No silent supplement" rule applies here. Claude is instructed to report the shortfall and stop, and it must not fill the hole from web search or model knowledge without asking. The prescribed message names the result count and the tool, then lays out four choices:

```
The search returned [N] results from [tool]. Coverage appears thin for [rule / issue]. Options: (1) broaden the search query, (2) try a different research tool, (3) search the web — results will be tagged `[web search — verify]` and should be checked against a primary source before relying, or (4) leave `[RULE TO VERIFY]` and stop. Which would you like?
```

The first two options retry the search, either with a wider query or with another tool. The third turns to the web, with a visible tag on the results and a check against a primary source before anyone relies on them. The fourth leaves a `[RULE TO VERIFY]` marker and goes no further. Whether lower-confidence sources are acceptable is for the supervising attorney to decide.

The habitability issue's Rule block also holds a `RESEARCH NEEDED` entry, which states what the student has to find. The memo's Research gaps summary collects that entry with all the others in one list, so the student can take them systematically and run `/research-start` on each for a research roadmap.